**Question:** All I wrote is one skill for Claude, with no server and no commands. The submission page doesn't seem to have a "skill" choice. How do I publish it?

**Answer:** Skills aren't a submission type on their own in Anthropic's directory. A listing there is either a plugin bundle or an MCP connector, so put your skill in a plugin bundle. A bundle is one listing that packages whatever the plugin folder contains, whether that's skills, an MCP connector reference, commands, agents, or any combination. It comes from a GitHub repository that must be public before the listing goes live. From a paid Claude plan, open claude.ai/directory/manage, select **Submit new**, and choose **Plugin bundle**.